The phone menu at Tomás's veterinary clinic offers appointments, prescriptions and opening hours. Owners keep calling with questions that fit none of these, and his receptionist ends up taking the calls. He wonders whether adding more menu options would fix it.

The description of the Anthropic and Vapi webinar "Voice and Intelligence: Building the Human Interface for Customer Experience" makes an argument about this problem. In its words, "Scripted phone systems only handle what the script anticipated. Most callers want something it didn't." The alternative it proposes is a voice agent that reasons, which it says "can still handle it anyway."

These are the description's claims. Tomás can hear the broader discussion in the on-demand webinar on claude.com, which features Nikhil Gupta of Vapi and Marius Buleandra of Anthropic's Applied AI Team.